**Q: Last week I had Claude on iOS add a few calendar events and reminders. Is there any record of that in the chat, or does it disappear once the action is done?**

There is a record. Claude in the iOS app takes these actions by using tools, which are its connections to apps such as Calendar, Reminders or Maps. That tool use is preserved in the conversation history in the same way as any other tool use.

For example, if you asked "Schedule a dentist appointment for next Friday at 10 AM" and Claude used the calendar tool to add the event, that use stays part of the conversation where you made the request. The same holds for adding an item to a reminder list or displaying places on a map.